A developer at a property management company has built one assistant that handles maintenance tickets, rent records, tenant messages and more, with dozens of tools attached, and it has become unreliable. Anthropic's article "Building multi-agent systems: When and how to use them" (January 23, 2026) names specialization as one situation where multiple agents help. Specialized agents whose focused toolsets match their responsibilities can improve reliability compared with one agent holding dozens of tools.

Anthropic describes three kinds. Tool set specialization gives each agent a narrower set of tools. System prompt specialization gives each agent its own persona, constraints and instructions where those would conflict if combined. Domain expertise specialization lets each agent carry deep subject context that would overwhelm a generalist. The developer can check which of the three describes the assistant's trouble before deciding how to split it.